Parsing error messages with regular expressions is how a veterinary clinic's appointment assistant decides what went wrong in a Claude API call. The developer wants a readable category such as "rate limited" or "bad credentials" without searching message text or memorising HTTP numbers.

The Claude API SDKs supply that category. `APIStatusError` is the Python SDK's base class for non-2xx HTTP responses, and each of its subclasses has a `.type` property holding the API's error type string. Code can therefore classify a failure by name instead of by status code:

```python
try:
    msg = client.messages.create(...)
except anthropic.APIStatusError as e:
    if e.type == "authentication_error":
        ...  # invalid or missing API key
```

TypeScript, Ruby and PHP also use `.type`, Java uses `.errorType()`, and Go uses `.Type()`. A network failure before any response raises `APIConnectionError` in Python, which is a sibling class and needs its own `except` clause.